Imagine a system prompt containing a discount code along with a rule never to disclose it. When such a conversation is summarized on Claude Sonnet 5.6 or Claude Opus 5.6, the API's built-in prompt asks for the code to be left out and the rule to be kept; things the user shared may stay in. That isn't a guarantee, so don't show the summary to end users. If you write your own `instructions`, give equivalent directions. This is the default prompt of on-demand compaction, a beta under the header `compact-2026-09-04`.